Changing a resource's type is something the Anthropic Terraform provider won't do through an address refactor. If your plan halts and reports `Unable to Move Resource State`, look for a `moved` block whose old and new resources have different types. For a workspace going from `anthropic_workspace` to the beta type, drop that approach and follow the steps published on the Terraform Registry page for `anthropic_beta_workspace`.